About 100 bytes is the ceiling for the Unix sockets that live in the work directory of the breaking-change tool for Anthropic's Terraform provider, so a deeply nested `-work DIR` path should be avoided. That flag is one of four optional ones, with `-json`, `-terraform PATH` and `-seeds FILE`, on the form that compares checkouts OLD and NEW. A separate form serves one checkout. Both belong to `tfcompat` in anthropics/terraform-provider-anthropic:

```
tfcompat [-json] [-terraform PATH] [-work DIR] [-seeds FILE] OLD NEW
tfcompat serve CHECKOUT
```